Cell, volume 187, pages 1828-1833, carried a 2024 article by M.A. Fischbach and C.T. Walsh titled "Problem choice and decision trees in science and engineering." Anthropic's bio-research plugin, in the knowledge-work-plugins GitHub repository, includes a skill that names this article as its foundational reference. The skill is scientific-problem-selection, which helps scientists pitch project ideas, troubleshoot stuck projects and make strategic research decisions.